Before handing desktop work to Claude, ask whether speed matters for the task. A person performing the same computer actions directly might be faster, so time-critical interactions are a weaker match. Jobs that can wait, such as gathering information in the background or running automated software tests, are the better candidates, provided the environment is a trusted one. This guidance on latency applies to Claude's computer use tool.